**Declaring the tool does not read or write anything by itself**

Adding a file-editing tool to a Messages API request lets Claude ask for file operations, but the reading, writing and modifying happen in functions that you write. Those helpers may also keep backups so that a mistake can be undone. On top of them sits a dispatcher, a function that looks at the command type of each call from Claude and processes it accordingly. This division of labor defines an implementation of the Claude API text editor tool, `str_replace_based_edit_tool`.